# Briefing: sub account scopes for Zoom signage and SIP trunks

Several Zoom classic OAuth scopes ending in `:master` are described in terms of a sub account's information. The details below come from the classic scopes reference in the Zoom plugin's oauth skill, kept under `partner-built/zoom-plugin` in `anthropics/knowledge-work-plugins`.

**Rooms Web scopes are narrow.** `room:read:master` views a sub account's Zoom Rooms information and has a single associated API, List Digital Signage library playlist published rooms. Its counterpart `room:write:master` manages that information through four APIs: Update Digital Signage library playlist published rooms, Add a digital signage image or video, Update a Digital Signage image or video file, and Delete a Digital Signage content item.

**The admin scope for rooms is wider.** All four of those write APIs also appear under `room:write:admin`, which concerns all users' Zoom Rooms information. That scope adds signage content folders, signage URLs, library playlists and E911 digital signage. It further manages folders and content in the Zoom Rooms background image library, adds and deletes calendar resources, deletes a calendar service, and starts the calendar service sync process.

**SIP trunks use one scope for viewing and managing.** `sip_trunk:master` covers a sub account's SIP trunk information across five areas:

- Trunks can be listed, assigned and deleted.
- Trunk configuration can be retrieved and assigned.
- Numbers can be assigned, listed as SIP trunk numbers, and removed with Delete all numbers.
- Internal numbers can be added, listed, updated and deleted.
- Internal call-out countries can be added, listed and deleted.